Image and document URLs may change between Claude API requests without harming preserved thinking, provided the new URL serves the same bytes as the old one. The prefix check, which confirms that the conversation before a replayed thinking block is unchanged, accepts a rotated or re-signed link under that condition. The allowance depends on identical content: it covers a new address for the same file, not an address that returns different bytes.